**How to build a sensitivity table under Anthropic's lbo-model skill**

A sensitivity table in a leveraged buyout (LBO) model shows how a return measure changes as the assumptions on its row and column axes vary. The measure is IRR (internal rate of return) or MOIC (total proceeds divided by total investment). The lbo-model skill in Anthropic's financial-services repository gives Claude the following procedure.

1. **Choose an odd grid.** Use 5×5 or 7×7, never 4×4 or 6×6. Odd dimensions guarantee a true center cell.

2. **Center both axes on the model's actual assumptions.** The values run symmetrically around the base case. With a base entry multiple of 10.0x, the axis reads:

```
[8.0x, 9.0x, 10.0x, 11.0x, 12.0x]
```

3. **Write explicit formulas.** Excel's DATA TABLE function may not work with openpyxl, the Python library that the skill uses for standalone .xlsx files. Each cell should instead hold its own formula that references the row and column headers.

4. **Use mixed references for the headers.** The skill's examples are:

```
$A5   row input
B$4   column input
```

5. **Highlight the center cell.** It represents the base case and gets a medium-blue fill, `#BDD7EE`, with bold font.

6. **Run two checks.** First, the IRR or MOIC in the center cell must equal the model's actual IRR or MOIC output; the skill calls this match the proof that the table is wired correctly. Second, every cell should display a different value. A grid of identical numbers means the formulas aren't varying correctly.